**Decision guide: edit or compose a QuickDesign avatar frame**

This guide follows the rule "Edit the avatar, don't regenerate it" from the QuickDesign skill (quickdesign plugin, GitHub repository anthropics/claude-plugins-community). The rule applies when a user supplies an avatar, meaning a selfie, lifestyle photo or portrait. If the setting is unchanged, Claude is to have the image-edit model modify that photo instead of composing a new frame. An edit-style prompt asks for an in-place change to the photo, while a compose-style prompt asks for a fresh image.

**Start from the default.** In UGC (user-generated content) ads that depend on real-creator authenticity, the skill treats edit-style as correct and describes compose-style as "the regression".

**Choose edit-style when:**
- The avatar is a real creator selfie or lifestyle photo.
- The setting is the same in the photo and in the video segment being made.
- Only one local change is needed, such as a held product, a pose change or a state change.
- The user wants something that looks like a real social post rather than an AI-generated render.

**Choose compose-style only when a new frame is needed:**
- The setting must change, as in "she's now in a kitchen, not a bedroom".
- Outfit, pose, setting and lighting or a similar group of things change at once.
- The photo is too far from the target composition to edit, for example a portrait when the target is full-body.
- The user explicitly asks for a "polished" or "studio" look.

**Check before escalating.** A change can feel too big to edit. At that point the skill has Claude ask whether a fresh frame is really needed, or whether the change could be split into smaller edits across segments, before it writes a compose-style prompt.